The next contract renewal is the cutoff that matters for Claude Enterprise organizations whose usage is limited per seat. After that date, the older billing model can no longer be continued. This applies to seat-based Enterprise plans, which are recognizable by seats named Standard and Premium in Organization settings > Members. An organization planning its renewal should therefore not count on renewing with those two seat types.